**Briefing: Cox Communications' first year of AI with Claude and Accenture**

A Claude customer case study dated June 29, 2026, describes how Cox Communications set out to rebuild the way it markets and sells, working with Claude and with Accenture, its strategic transformation partner.

**The company.** The case study calls Cox the largest private broadband provider in the United States. Its 15,000 employees serve six million customers over a fiber network that reaches roughly 12 million homes and businesses. The commercial business sells broadband, wireless and connectivity to companies of every size.

**Return.** Cox achieved a 7x return on its first year of AI investment, according to the case study.

**Marketing.** Three figures were reported for Cox's business-to-business (B2B) funnel. Speed to market was 55% faster, and campaign efficiency was 40% higher. The third figure, a 2-point lift in B2B marketing conversion, was described as an early indication.

**Sales.** The cost of validating and enriching sales leads fell by 86%, while accuracy rose from 18% to 97%. The preparation that a seller does before a sales call dropped from hours to minutes.

**Workforce adoption.** Use of Claude Code grew to about 2,500 people at Cox. More than half of those users were outside engineering.

All of these numbers are the case study's reported results as of June 29, 2026.